Before signing off on a new AI agent, a risk officer at an insurance company wants to know how bad things could get if it went wrong, and whether anyone would notice. Two questions in Anthropic's four-question agent risk framework, from Deputy CISO Jason Clinton's CISO guide, cover this. The blast radius question uses a quick calculation of scope times severity. Scope asks whether a bad actor or alignment incident had access to one file or the whole organization. Severity asks whether the result would be an anomaly, an annoyance, a data exposure or a true incident. The observability question asks whether agent actions can be told apart from user actions, and whether they land in the SIEM, the system where the security team collects its event logs.